**"Will it finish before lunch?"**

Before starting a database migration job, users of a developer tool want to know roughly how long the agent will be busy. The tool's author has been keeping a hand-made table of durations per task type, and it is always out of date.

The agent runs Claude Opus 5.6, which can estimate how long its own work will take without any changes to the prompt. Simply ask it, either about one task or about a whole roadmap. Label the result as approximate in the interface, because these estimates are rough.

Who does the work matters too. Claude Opus 5.6 usually assumes that it performs the work itself. That suits the migration agent. When the same tool is asked to size a job for human engineers, the prompt has to say so, for example: "Two engineers will do this by hand. How long will it take?"